**My understanding is that Lumin's extension is built only for Claude, since it's in the Claude marketplace. Is that right?**

No, its listing describes a wider target. According to Lumin's page in the Claude marketplace, the extension's tools are designed for integration with "any Model Context Protocol–powered system," meaning any system that runs on the Model Context Protocol. The listing gives the purpose as reducing friction and simplifying how files, signatures and collaboration flow through such a system. That is the listing's own claim about the design. The tools in question handle user profiles, workspaces, signature requests, document uploads and Markdown-to-PDF conversion.